`claude mcp reset-project-choices` resets project approvals for MCP (Model Context Protocol) servers in Claude Code. Claude Code may prompt you to approve servers defined in `.mcp.json`, the configuration file at the project root. If you rejected a server at that prompt and it now doesn't appear, run the command from your shell, then restart Claude Code to get the prompt again:

```bash
claude mcp reset-project-choices
```